**Q: Sent in my application for Anthropic's alignment research credits last week. When does it get looked at? I have experiments to run.**

Anthropic evaluates submissions to its External Researcher Access Program on the first Monday of each month, a schedule that helps it manage the program sustainably. Expect your application to wait for the next of those Mondays. If the timing is a real obstacle, a pending application doesn't block you from purchasing API credits in the interim, and a Claude Console account gives you API access to the Claude model family immediately. Keep in mind that Anthropic doesn't send individual responses to submissions it does not approve.